**`session.status_idle` with `requires_action`**

`session.status_idle` with a `stop_reason.type` of `requires_action` is the event a Claude Managed Agents (beta) session emits when it has nothing else to do and a tool call is still waiting. The `stop_reason.event_ids` array lists the calls that are waiting on you. Besides calls that need approval, the list includes custom tool calls, which your application runs itself, that still need a custom tool result.